**Which Claude models give the steepest discount on prompt cache reads? I remember it being a flat 90% off.**

The flat figure is no longer a safe assumption, because the price of a cache read depends on the model. As a share of the model's base input price, a read costs:

- **2.5%** on Claude Fable 5.2, Claude Mythos 5.2, Claude Fable 5.1 and Claude Mythos 5.1
- **5%** on Claude Opus 5.6, Claude Opus 5.5, Claude Sonnet 5.6 and Claude Sonnet 5.5
- **10%** in the general case, which is the rate you remember

The steepest percentage is not always the lowest dollar amount. Claude Mythos 5.1 reads cost $0.25 per million tokens (2.5% of $10), while 5% of Claude Sonnet 5.6's $2 input price is $0.10.